**Telling an error result apart from a process failure**

A run that ended with an error result needs its handler listed ahead of the general process-failure handler, since the first exception class inherits from the second. In the Claude Agent SDK for Python, the complete pattern handles a missing Claude Code installation first, the error result second, the failed process third and JSON parsing last. Around the `query()` loop, that means `CLINotFoundError`, then `ResultError`, then `ProcessError`, then `CLIJSONDecodeError`.

```python
try:
    async for message in query(prompt="Hello"):
        pass
except CLINotFoundError:
    print("Please install Claude Code")
except ResultError as e:
    print(f"Run failed: {e.subtype=}")
except ProcessError as e:
    print(e.exit_code)
except CLIJSONDecodeError as e:
    print(e)
```